**Our head of security is leaving and we're moving offices to another city. Does Anthropic need to hear about this for our Cyber Verification Program grant?**

Quite possibly on both counts. At every access level of Anthropic's Cyber Verification Program (CVP), an organization must give Anthropic a named security contact, someone who may receive security and misuse alerts and is able to act on them. If the person leaving is that contact, you need a replacement. The customer must also notify Anthropic within 30 days of a material change to any of four things: its security posture, its ownership, its headquarters, or its security contact. A new security contact falls under that list, and so does the move if it is a material change to your headquarters.